**Finding the Claude Code plugin for Lua, Ruby or PHP**

Lua's language server binary, `lua-language-server`, can come from Homebrew, a Linux package manager or its releases page; the Claude Code code intelligence plugin that starts it is `lua-lsp`. For Ruby, the binary is the `ruby-lsp` gem and the plugin carries the identical name, `ruby-lsp`. PHP's binary, `intelephense`, is installed with npm and is used by the `php-lsp` plugin. Once a pair is in place, Claude sees errors after its edits in terminal sessions.